Reading events from Claude Managed Agents, a developer may come across the fields `evaluation` and `evaluated_permission`. They come from the permission system, which can be configured per tool and which extends to custom tools. The feature is called permission policies, and a policy's type is `always_ask`, `always_allow` or `auto`, the last of which can end in any of three outcomes.